# Runbook: cutting off one agent's grant access

This runbook applies to self-hosted Claude Managed Agents with workload authorization grants (beta). With grants, the server obtains an OAuth token per agent for an MCP server, using a `wag` credential stored in a vault.

**Leave the `wag` credential and its vault where they are.** Deleting or archiving either one causes running sessions to call the MCP server with a different credential, or with none.

Work through these steps:

1. Take the MCP server's entries and toolsets off the agent, and off every subagent listed by any version of the agent. From then on, new calls under the grant fail, although a call already in progress can complete.
2. Ask the authorization server's administrator to refuse the agent and those subagents and to revoke their tokens.
3. Restart your servers. Until the last one has restarted, a token that a server still holds works again if someone restores the entry.
4. Find any other vault credential for the same MCP server and revoke it at the place that issued it.

Step 2 is not enough alone because of how long tokens live. A token that has been issued can keep working up to its expiry, revoked or not. Your servers also reuse a session's token until it is close to expiring, for no longer than an hour, and during that time the session can miss a change made at the authorization server.

The procedure targets an agent and not a person. The agent's author can go on using other agents that the authorization server allows.